Coaches on a fitness platform upload looping GIFs of exercises, and the developer wants Claude to write step-by-step captions. Each caption describes someone standing at the start position and says nothing about the movement.

The cause lies in how the Claude API handles image formats. It accepts four: JPEG (`image/jpeg`), PNG (`image/png`), GIF (`image/gif`) and WebP (`image/webp`). Animation is not supported, so only the first frame of an animated file is used.

To convey motion, the application can pull several frames out of the GIF and send them as separate `image` blocks in one request, labeled `Image 1:`, `Image 2:` and so on, because multiple images are analyzed jointly. For a base64 source, the `media_type` field carries one of the four values above. Uploads in any other format need converting to a supported one before they go to a model such as Claude Opus 5.6.